**Client toolset: one declaration, two levels of settings**

A client toolset is a single, nameless entry in the Claude API's `tools` parameter that declares a fixed set of member tools. Computer use and browser use are both declared this way. Settings are split over two levels:

| Property | Where it is set |
| --- | --- |
| `cache_control` | On the toolset entry |
| `allowed_callers` | On the toolset entry |
| `defer_loading` | For each member tool |

The entry has no `name` field, unlike a user-defined tool definition.